"The prompting playbook" is a session at Code w/ Claude 2026. Its subject is the application of core prompting principles to agentic systems, which the session description characterizes as systems that plan, act, and adapt. The session is listed on claude.com among the Code w/ Claude sessions.